**Shorter model names and IDs in Claude Code 2.1.311**

Some model names and IDs in Claude Code lost a suffix, along with its label, on October 26, 2026. Version 2.1.311 made this change only for models on which the suffix does nothing. A name written with the suffix is still accepted. The suffix in question is `[1m]`.